Wrap, attach, send: a file reaches the Claude API from the Anthropic Java SDK in that order. First the content is wrapped with `MultipartField.<InputStream>builder()`, imported from `com.anthropic.core.MultipartField`. Next the wrapped field is attached to the request with `FileUploadParams.builder().file(...).build()`, imported from `com.anthropic.models.files.FileUploadParams`. Finally the request is sent, and the result is a `com.anthropic.models.files.FileMetadata`. The sending call is `client.files().upload(params)`.

```java
FileUploadParams params = FileUploadParams.builder()
    .file(
        MultipartField.<InputStream>builder()                    // wrap
            .value(new ByteArrayInputStream("content".getBytes()))
            .filename("document.txt")
            .contentType("text/plain")
            .build()
    )                                                            // attach
    .build();

FileMetadata fileMetadata = client.files().upload(params);       // send
```